**Showing SVG graphics from a Claude Code mod**

For users of the Desktop app or the VS Code extension, a Claude Code mod can display SVG markup such as a small bar chart. The markup goes into the `source` prop of the `Svg` element, next to `alt`, `width`, and `height`.

```javascript
Svg({
  alt: 'Three bars of rising height',
  width: 120,
  height: 60,
  source: '<svg xmlns="http://www.w3.org/2000/svg" viewBox="0 0 120 60">...</svg>',
})
```

The `...` marks where the shapes belong. Terminal users see nothing in a pane whose whole content is this element, because such a pane opens empty in the terminal.